The chief information officer of a regional bank is unwilling to roll out an AI model on the strength of a demo. He wants to see how it performs on the bank's own applications and records first. Anthropic's October 21, 2026 announcement of its partnership with HCLTech described a route for this. Through HCLTech's dedicated Anthropic Business Unit and Center of Excellence, HCLTech's forward-deployed engineers would set up secure sandbox environments. A sandbox here is a test environment in which a client can try Claude against its own systems and data before deploying it. As an HCLTech client, the bank would therefore test first and deploy afterward, with HCLTech's engineers doing the setup. The announcement described this as work HCLTech would do going forward.